A user watching an agent work may decide partway through that it should stop, or that it should pursue a different approach. In an application built on the Claude Agent SDK, sending that cancel signal or redirecting Claude during the task is a matter of interrupting the agent. The SDK feature suited to such mid-task interruptions is streaming input.